# Worked example: reading an OpenTelemetry trace of the Messages tool runner

The tool runner is the Anthropic SDK helper that runs your tools and sends their results back to Claude. Here an application with both SDK tracing and Claude API tracing calls it inside its own `answer_question` span. A span is one step in the trace, and indentation shows parent and child.

```text
answer_question                              your code
  anthropic.messages.tool_runner             SDK
    anthropic.messages.create                SDK, client
      anthropic.messages.create              API, server
        anthropic.model_request
        anthropic.tool_use web_search
        anthropic.model_request
    anthropic.custom_tool_use get_weather    SDK
    anthropic.messages.create                SDK, client
      anthropic.messages.create              API, server
        anthropic.model_request
```

**First request.** The SDK's client span wraps a server span of the same name. Below the server span, the API adds one `anthropic.model_request` per model request and one tool span per use of a server tool or MCP connector tool that it runs. Web search is run by the API, so it sits between two model requests within a single Messages API request.

**Custom tool.** In the second model request, the model asks for `get_weather`. That ends the first request. The tool runner executes the tool, which yields a span directly under `anthropic.messages.tool_runner`.

**Second request.** The tool result goes out in a new request, and the final answer comes back.

Every row marked SDK originates in your application: the tool runner span, the custom tool span, and both client spans. Without SDK tracing, none of them exist.

Take care when totaling tokens from this trace. Each request reports its usage on several of its spans, so a sum over all rows counts the same tokens repeatedly.